**Where can I check how many seats our agency has in Claude for Government and how many people are using them?**

Open the **Seats** page in the organization admin area of Claude for Government. It is meant for organization owners who need to see how many seats of each tier are available and how many are in use. The page lists every seat tier, and for each one it shows how many seats your organization holds and how many of those are currently assigned to users. Comparing the two numbers tells you whether a tier still has room. The Seats page only displays this information, so changes to users, tiers or seat counts happen on other pages or go through a tenant administrator.